**Questions and answers on the Markdown to Word plugin listing**

*What does the plugin do, and where is it found?*
Markdown to Word takes Markdown and returns a Word file in .docx format. A user can paste in an answer from the chat, a README or notes. Its page in the Claude marketplace is claude.com/marketplace/plugins/markdown-to-word.

*Who built it?*
The listing reads "Made by Pagespool."

*What does the Verified label on the page mean?*
Verified is the plugin's developer tier. It is given to plugins from developers whose identity has been verified by Anthropic, so it indicates that Anthropic has verified Pagespool's identity.

*What is included?*
Two items appear under "What’s included". The first is Pagespool for Pandoc, and the second is named markdown-to-word.

*Does the plugin connect to an outside address?*
Yes. The listing shows Pagespool for Pandoc as connecting to api.pagespool.com.

*When is the markdown-to-word component meant to be used?*
Its description opens: "Use when someone wants text as a Word document (.docx) that they can edit, or as an EPUB book for an e-reader such as a Kobo or Kindle." It therefore serves two requests, one for an editable document and one for an e-book.

*What kind of input does that component cover?*
Markdown that the person already has is covered, and the description offers notes and a README as examples.